**Pre-launch checklist: tool use with extended thinking on the Claude API**

Run through these items before shipping an agent that calls tools while extended thinking, a fixed thinking budget set with `budget_tokens`, is turned on.

**1. `tool_choice` is `auto` or `none`.** Forcing a tool call with `any` or with a named tool is incompatible with extended thinking. The API answers with a 400 error reading `Thinking may not be enabled when tool_choice forces tool use.`

**2. The loop preserves the assistant turn.** When your code sends tool results back, the assistant turn must go back whole, opening with its thinking block. Dropping that block produces no error; the request is simply served with thinking off. Ending the request with a prefill has the same silent effect, so test for the presence of thinking blocks instead of waiting for a failure.

**3. You have decided when Claude should think.** Interleaving means thinking after tool results. It requires the `interleaved-thinking-2025-05-14` beta and a model on which interleaving works. Leave the beta out and Claude thinks a single time, at the start of the turn.

**4. Claude Opus 4.6 has its own path.** Sending the beta to Claude Opus 4.6 accomplishes nothing, because that model ignores it. Configure adaptive thinking for it.

**5. The budget fits the context window.** Under the interleaved thinking beta, a budget larger than the model's context window returns a 400 with the message "`thinking.budget_tokens` should not exceed maximum possible tokens in the context window." Bring the budget down to the context window size or less.